**Q: If I remember right, `/seo-audit` in the Marketing plugin treats a page as stale after a year without updates. Is that so, and what counts as thin?**

You remember correctly. In its content gap analysis, the `/seo-audit` skill in the Marketing plugin (anthropics/knowledge-work-plugins) flags content freshness problems as pages that haven't been updated in 12+ months and may be losing rankings.

Thin content means pages with insufficient depth to rank. The skill describes these as under 300 words for informational queries, lacking substance. The 300-word figure is given specifically for informational queries, one of the skill's four search intent types.